Offline access is the permission that lets an app keep its access after a user signs in with Claude, a beta feature of Claude Platform. The user approves it during sign-in. On approval, Anthropic makes a sign-in connection, the record of a lasting link between the app and that user's Claude account, which lets the app get new ID tokens without another sign-in. A sign-in that lacks offline access makes no connection at all.